`write_html(out, data, component_js, title, bg, font)` is the chartkit function for interactive output in the graphing skill of Anthropic's claude-tag-data-viz plugin. It produces a self-contained page by inlining React, ReactDOM, react-is and Recharts from `third_party/`, so the file opens offline. The JavaScript component passed as `component_js` reads its data from `window.__CHART_DATA__` and renders into `#root`. A call, with chartkit imported as `ck` and the component held in `component`, looks like this:

```python
ck.write_html("out/report.html", data, component, title="What the chart shows")
```